Seven event types share the `workflow_run.` prefix in Claude Managed Agents (beta, header `managed-agents-2026-04-01`):

```text
workflow_run.created
workflow_run.status_running
workflow_run.status_idle
workflow_run.status_ended
workflow_run.error
workflow_run.phase_started
workflow_run.phase_ended
```

They describe a workflow run's creation, status changes, errors and phases. The session's stream carries them when the agent that the session runs has dynamic workflows turned on. All seven include the field `workflow_run_id`, which the Java SDK calls `workflowRunId`, the PHP SDK calls `workflowRunID`, and the C# and Go SDKs call `WorkflowRunID`.